A developer at a language-tutoring startup has been asked to reorganize the team's Claude Console workspaces from the command line. He installed the `ant` CLI months ago and isn't sure his account or his tooling is ready.

Two prerequisites apply before he signs in for an access token with the `org:admin` scope, the short-lived credential that manages a whole Console organization. First, his own account must hold the admin role in that organization. A person without it can't sign in with this scope. Second, the `ant` CLI must be the latest version. He prints the installed version:

```bash
ant --version
```

Then he compares that output with the newest release listed at https://github.com/anthropics/anthropic-cli/releases. If his copy is older, he installs the latest version before signing in.